A consultant returns to a golf course management client a year after connecting Claude to its tee time system. He signs a new server certificate, verifies it against his copy of `ca.crt`, and assumes the signing authority is still accepted.

His verification compared only local files. On a Claude Enterprise MCP tunnel with your own certificates, whether the certificate authority (CA) is active has to be read from the tunnel's page. He prints the SHA-256 fingerprint of `ca.crt`, and an Owner looks for it under **Certificates**. The step can be skipped only when the CA was added earlier in the same task, which isn't so here.

If the CA isn't active, there are two outcomes. A CA that was never added must be added. A CA that was revoked or has expired must be replaced.